An engineering manager at a logistics firm is impatient to combine two agents today, although one of the sequences they share has no test yet. He asks why the work cannot simply go ahead.

In Anthropic's single-agent-loop-kit, the merge step tells Claude to read the "Break map" in `PLAN.md` for the rows this kind of change can cause, and to stop and say so if a chain or a break the change touches has no task. The two gaps are treated differently. A chain needs its task before the change. A gap in the break map is the person's call, as "No change without a task on its chains" in `SKILL.md` says. The manager's gap is a chain, so the task comes first. The kit gives the reason: "A change measured on an eval that cannot see its chains has not been measured."